**Onboarding memo: reading a Helm MCP tunnel deployment when you learned on Compose**

You have been running MCP tunnels (a Claude Platform feature in research preview) on a laptop with Docker Compose, and the shared cluster uses the Helm chart. The provisioning tool is the same in both places. It is a binary called `setup` that ships inside the `mcp-proxy` image, and it produces a tunnel's certificates and retrieves its token. Four things are worth comparing.

*Who starts it.* With Compose you type the command, in the form `docker compose run --rm setup <subcommand>`:

```bash
docker compose run --rm setup renew-cert --output=dir:/path
```

Under Helm, the chart's hooks and CronJobs run `setup` for you.

*Where results go.* Both `setup init` and `setup renew-cert` write to an `--output` destination, which is either `dir:/path` or `k8s-secret:NAME`. Outside a Kubernetes pod the flag is required. In a pod, the binary auto-detects the destination and defaults to `k8s-secret:mcp-tunnel`. The chart does not rely on that default: it passes `k8s-secret:<release>`, so look for a secret named after the Helm release.

*Which tunnel it uses.* `setup init` attaches to the tunnel whose `tnl_...` ID it receives through `--tunnel-id` or `TUNNEL_ID`. Given no ID, it creates a new tunnel, except on a re-run, when it reuses the tunnel ID already stored in the output. The ID saved in your laptop's directory is not in the cluster's secret, because those are separate destinations.

*The starting token version.* This one matches. The chart passes `1` as the initial `--token-version`, the same value that the Compose example uses.